`option.WithResponseInto()` is the Anthropic Go SDK request option that exposes the raw HTTP response. Declare an `*http.Response` variable and pass its address. The call still returns the parsed message, and the variable gives access to the status code and headers.

```go
var response *http.Response
// params is an anthropic.MessageNewParams value
message, err := client.Messages.New(context.TODO(), params,
	option.WithResponseInto(&response),
)
if err != nil {
	// handle error
}
fmt.Printf("%+v\n", message.Content)
fmt.Printf("Status Code: %d\n", response.StatusCode)
fmt.Printf("Headers: %+#v\n", response.Header)
```